**Q: I'm locked out of my Claude account, and the in-app help menu needs me to be signed in. Am I stuck?**

You're not stuck. Go to the Claude Help Center, click the message icon in the lower right corner, start a conversation, and select "I can't login."

Through that route, Anthropic can still help with three kinds of request even though you can't access the account: account deletion, data exports and subscription support. If you're a paid subscriber asking for subscription support, expect to validate details about your account and the payment method you used, since the team needs those in order to assist.